# Lab exercise: let the model ID pick the thinking-off value

In this exercise you write a Python function for the Claude Messages API that decides how to request an answer with no up-front reasoning. The `thinking.type` value for this depends on the model, and the Models API reports which value each model accepts.

**Step 1. Fetch the model.** `client.models.retrieve` returns the model's details. Check `model.capabilities` before reading inside it.

```python
client = anthropic.Anthropic()

def thinking_off_value(model_id):
    model = client.models.retrieve(model_id)
    if model.capabilities:
        types = model.capabilities.thinking.types
        if types.disabled.supported:
            return "disabled"
        if types.between_tools.supported:
            return "between_tools"
    return None
```

**Step 2. Predict the results.** Write down what you expect for `claude-haiku-5-5`, `claude-opus-5` and `claude-sonnet-5-5`. Claude Haiku 5.5 and Claude Opus 5 take `disabled`. Claude Sonnet 5.5 takes `between_tools`. All three accept their value only when effort is `high` or lower, which the function above doesn't check.

**Step 3. Explain why the lookup comes first.** Each entry under `capabilities.thinking.types` has a `supported` flag. Sending a `thinking.type` whose flag is `false` gets a 400 error from the Messages API, so one read ahead of the request prevents the failure.

**Step 4. Handle `None`.** A model accepts one of the two values or neither. Claude Sonnet 5.6 always thinks, and code that turns off thinking fails on such a model. When the function finds no accepted value, the caller should send no thinking-off setting and use `low` effort. Low effort runs on models that always think and on models that let you turn thinking off, so that branch keeps working when the application changes models.